The upper bound on a fix, in hill-climbing a Claude-powered app on an eval, is the amount of the metric currently lost by the cases that show the targeted failure behavior. No fix for that behavior can gain more. To estimate the bound, count the cases showing the behavior and total what it costs the metric across them. Compare the result with the eval's noise floor, the score movement chance can produce, before spending a round.